The recovery check in Inference hooks (Claude Enterprise only) is Anthropic's probe of an AI security server after sustained webhook failures have tripped the circuit breaker. Probing begins 3 minutes after the trip and repeats at most about once per minute. Each probe is the synthetic prompt that **Test connection** uses: `source.application` is `config-test`, a normal signature is attached, and no user content is included. Give it an ordinary verdict, including on a server built to handle nothing but files.